Tom runs a small bakery and has linked his Google Drive to Claude Pro so Claude can look at his recipe files. He has also allowed his chats to be used to improve Claude, and he now wonders whether every file Claude reads goes along with them. Google Drive is a connector, and for consumer plans such as Claude Free, Pro and Max, the data Anthropic may use to improve its models does not include raw content from connectors. The same exclusion covers remote and local MCP servers. There is an exception Tom should keep in mind: data may be included if it is directly copied into his conversation with Claude. A recipe he pastes into the chat can therefore be part of the data.